A front-end lead at a real estate company oversees teams working in Next.js and in Vue. Both are building virtual house tours in which buyers switch their cameras on and off during a call. She wants one shared rule for how a page learns that another participant's picture should appear or disappear.

The framework-integrations guide in the Zoom plugin, a partner-built plugin in Anthropic's knowledge-work-plugins repository, gives that rule for the Zoom Video SDK for web. It calls the pattern event-driven video rendering and says all frameworks should use it. The app listens on its client object for the `peer-video-state-change` event:

```typescript
client.on('peer-video-state-change', async ({ action, userId }) => { ... })
```

The handler receives `action`, which it compares with `'Start'`, and `userId`, which identifies the participant whose video it attaches or detaches. Both of her teams can register the same listener; the guide's Vue example does so inside `onMounted`.